A ticket lands on the desk of a developer at a real-estate listing site: "Get the description generator onto Claude's `2026-10-21` interface." The generator is written in Python, and the developer needs to know which library release to ask for.

The release is 2.0.0. Version 2.0.0 of the Anthropic Python SDK (the `anthropic` package) is the first to use Claude API version `2026-10-21`. Every Claude API request uses an API version, and this SDK uses the one that was current when its major version was released. A 1.x or 0.x installation predates 2.0.0 and so does not use `2026-10-21`.

The developer follows the guide "Migrating to API version 2026-10-21" to upgrade, then checks the running package:

```python
import anthropic

print(anthropic.__version__)
```

A number below 2.0.0 means the generator has not moved yet.